A bicycle mechanic wants to hand customers a Word sheet of maintenance steps labelled 1., 2., 3. and so on, generated by a script his nephew wrote. The nephew has bullets working but needs numbers.

With the `docx` JavaScript library, a numbered list is another entry in the Document's `numbering` config. Its level uses `format: LevelFormat.DECIMAL` and `text: "%1."`. The example in `docx-js.md`, the docx skill tutorial in the resume-generator demo of anthropics/claude-agent-sdk-demos, adds left alignment and an indent of `left: 720, hanging: 360`:

```javascript
{ reference: "first-numbered-list",
  levels: [{ level: 0, format: LevelFormat.DECIMAL, text: "%1.", alignment: AlignmentType.LEFT,
    style: { paragraph: { indent: { left: 720, hanging: 360 } } } }] }
```

Each maintenance step becomes a paragraph that points to this entry by its `reference` name:

```javascript
new Paragraph({ numbering: { reference: "first-numbered-list", level: 0 },
  children: [new TextRun("First numbered item")] })
```